**Decision guide: does the Boris Cherny financial services webinar fit your team?**

The questions below match a team's needs against what claude.com lists for "Claude Code for Financial Services: Learn from Boris Cherny, Head of Claude Code." The webinar is available on demand.

1. **Is your team an engineering team in financial services?** The session is described as hands-on and built for FSI (financial services) engineering teams.

2. **Do you want to take a Claude Code deployment further?** Technical teams looking to deepen their Claude Code deployments are the audience that the webinar names.

3. **Are you planning to build agents?** One learning point is how to build agents for FSI workflows with two tools, Claude Code and the Agent SDK.

4. **Is production your next step?** Best practices for deploying agents in production are on the agenda for three types: SWE (software engineering), compliance, and claims agents.

5. **Would it help to know what similar teams do?** Viewers hear how other financial services teams are bringing Claude Code and the Agent SDK into production. That includes the practical approaches those engineering teams are using to accelerate development, and the listing says viewers will learn approaches they can apply to their own deployments.

6. **Do you want to hear from the person who leads the product?** Boris Cherny is a featured speaker. The claude.com page lists him as Anthropic's Head of Claude Code and calls him the inventor of Claude Code.

A yes to the first two questions places a team within the webinar's stated audience. Questions three to five correspond to its three listed learning points.